**Unlink emails from Anthropic**

Unlink emails in Linked billing, part of Claude Platform OAuth (beta), go from Anthropic to the Admin and Billing members of the customer's organization. They are triggered when you unlink from your back end by either route, `auth.claude.com` or the Claude API. Unlinking in the Claude Console triggers no email. Anthropic doesn't guarantee that an email is sent or delivered, so tell the customer yourself every time you unlink them.